A Claude Code plugin author may see a finding such as a missing README while the validation run still passes. Such findings come from some, but not all, of the checks Anthropic's directory applies to submitted plugins, and they have no effect on the verdict line or exit code unless `--profile directory` (Claude Code v2.1.305 or later) is passed. In the output of `claude plugin validate`, they appear in the part that begins with `Plugin directory checks for`.